`OTEL_LOG_RAW_API_BODIES` is an environment variable that Claude Code, Anthropic's agentic coding tool, added in version 2.1.111. It causes the full bodies of API requests and API responses to be emitted as OpenTelemetry log events. The stated purpose of the variable is debugging.

```
OTEL_LOG_RAW_API_BODIES
```